`enforcement_status` and `enforcement_actions` describe the restrictions and bans that Anthropic has open on a Claude Platform user profile, the record for one end customer. Anthropic can add values to these fields, so your code needs a fallback for each value it doesn't know:

| Field | Fallback for an unrecognized value |
| --- | --- |
| `enforcement_status` | `restricted` |
| `enforcement_actions[].type` | `restriction` |
| `enforcement_actions[].reason` | `unspecified` |
| `enforcement_actions[].action` | `null` |